**Q: I've joined a Zoom Video SDK session in my Vue app, and now I'd like my own camera to show up on the page. What are the steps?**

The Vue 3 example in the Zoom plugin for Claude (anthropics/knowledge-work-plugins) does it in four steps. It awaits `startVideo()` on the media stream, then calls `getCurrentUserInfo()` on the client to learn the local user's `userId`. That `userId` goes to `attachVideo` along with `VideoQuality.Video_360P`, and the element that comes back is appended to the video container. In the code, `client`, `stream` and `videoContainer` are refs for the SDK client, the media stream and the container `div`.

```typescript
const startVideo = async () => {
  if (!stream.value || !client.value) return;
  await stream.value.startVideo();

  const currentUser = client.value.getCurrentUserInfo();
  const element = await stream.value.attachVideo(
    currentUser.userId,
    VideoQuality.Video_360P
  );
  videoContainer.value?.appendChild(element);
};
```